`POST /v1/organizations/invites` invites someone to a Claude Console organization through the Admin API. Two companion requests act on existing members, one changing a role and one removing the member:

```
POST   /v1/organizations/invites
POST   /v1/organizations/users/{user_id}
DELETE /v1/organizations/users/{user_id}
```

All three are sensitive actions, the Admin API's name for requests that can change access, weaken protections or move data. By default each needs an access token with the `org:admin` scope. If the invitation, role change or removal concerns an admin, only some credentials are allowed to send it.